**I subscribed to Claude through the App Store. I assume usage credits are only for people who pay on the website?**

That assumption is wrong. Usage credits are the pay-as-you-go balance for continuing past the limits of a Pro, Max, or Ultra plan, and people who subscribed through the App Store or Play Store can get them too. In the Claude mobile apps, wherever in-app purchases are available, you can buy usage credits and set a spend limit. One setting is missing from the apps: auto-reload, which buys more credits automatically when your balance falls below a threshold you set, is only available on the web.